**`served_version_id`: the version members receive**

`served_version_id` on a Claude Enterprise Plugins API plugin object identifies the version that members are served. Its sibling, `latest_version_id`, identifies only the newest version. Because `served_version_pinned` is `false` by default, the served version normally follows the newest one. The two IDs still differ while a version waits for its content scan, meaning it has been stored but the served version has not changed. This excerpt shows another case of differing pointers, a plugin pinned to an earlier version:

```json
{
  "served_version_id": "pluginver_01Km7tL4pR9xF5sU2zV3jP6q",
  "served_version_pinned": true,
  "latest_version_id": "pluginver_01Jd5sK2nQ8wE4rT6yU1iO3p"
}
```